**Optional request headers when uploading a skill version**

A request that creates a new skill version through the Claude API can carry a version string such as `2026-10-21` and a workspace ID in its headers. The Create Skill Version endpoint (`POST /v1/skills/{skill_id}/versions`) marks both as optional strings. The version string goes in the header named `anthropic-version`, and the workspace ID goes in the one named `anthropic-workspace-id`.